**Claude Tag**

Claude Tag, in public beta and currently available in Slack, makes Claude a member of workplace channels under its own identity. In an incident channel, each new incident gets a first responder, so a 10 p.m. Slack message asking for an urgent fix can be actioned immediately. The response itself becomes part of the development loop and part of the memory available for future incidents.